The second set of containers for a youth soccer league's fixture assistant never logged `relay authenticated`. The volunteer developer's instinct is to leave them running and start a third set.

Clean up first. In the no-gap change for an MCP tunnel in Claude Enterprise, a new Docker Compose project runs beside the first on a single host. It must pass a check at three steps: starting the new proxy, starting the new tunnel client, and testing with tool calls from Claude. When any of those checks fails, remove the new project before you try again:

```bash
docker compose -p "${NEW:?}" down
```

`NEW` is the shell variable that holds the new project's name, so run this in the shell where it was set, in the install's deployment directory. Also undo or correct the edit immediately, because the first project reads the same files when it restarts.